A translation agency wants to show a project manager how much an agent job cost at the moment its spending limit stopped it. The developer was about to estimate the figure by hand.

Claude Managed Agents already sends that number on the session's event stream. When a session hits its spend cap, it pauses with a `session.status_idle` event whose `stop_reason.type` is `budget_reached`. A `session.usage` event carrying the final cost immediately precedes that idle event, so a client that keeps the latest usage event has the cost when its loop breaks. In TypeScript (beta namespace):

```ts
const stream = await client.beta.sessions.events.stream(session.id)
let lastUsage
for await (const event of stream) {
  if (event.type === 'session.usage') lastUsage = event
  if (event.type === 'session.status_terminated') break
  if (event.type === 'session.status_idle' && event.stop_reason.type !== 'requires_action') break
}
```

The manager can then decide whether to raise or remove the session's `budget`, which resumes it.